An IT lead at a regional hospital network is planning one Zoom integration that will manage individual staff accounts, the teams they belong to, and the larger organizational units above them. He wants to know how the permissions are laid out before he drafts a list.

The granular OAuth scopes reference in the partner-built Zoom plugin (in the anthropics/knowledge-work-plugins repository) sorts the Zoom User product into three groups of endpoints. A scope is the permission string listed for an API endpoint, and each group has its own prefix:

- Divisions, with scopes starting `division:`, such as `division:read:division:admin`
- Groups, with scopes starting `group:`, such as `group:read:group:admin`
- Users, with scopes starting `user:`, such as `user:read:user:admin`

He can therefore draft his list in three parts and use the first word of any scope to tell which table it came from.